**What triggers `Unsupported regex feature in pattern field: ...`**

The Claude API error `Unsupported regex feature in pattern field: ...` (the `...` stands for text that varies) concerns a strict tool, one defined with `strict: true`. Its `pattern` relies on a regular expression feature that strict mode can't compile. Examples include a backreference, a word boundary, and a large `{n,m}` range. Simplifying the pattern is the fix.